**A colleague told me Chrome DevTools MCP comes with 29 tools. Is that number right, and what do they cover?**

Your colleague has it right. The Claude marketplace listing for Chrome DevTools MCP (chrome-devtools-mcp), the plugin that lets a coding agent drive and inspect a live Chrome browser, says it provides 29 tools. They span four areas: browser automation, performance profiling, network analysis and debugging. Clicking and typing are examples of automation, recording a performance trace is profiling, inspecting requests is network analysis, and reading console messages helps with debugging.